"Bring what you can," the option that moves content from a personal Claude account into a Team or Enterprise organization, is withheld when the personal account holds too much data to move. The migration screen states this. Two routes remain: keeping both accounts, or choosing "Start fresh." The second route is still available in this case, but it transfers nothing to the organization and is irreversible.